`safeguards_storage` and `transcripts_storage`, both under `inference_data_privacy`, may travel together in a single Claude Admin API request for an Enterprise Frontier Safeguards (EFS, beta) workspace. The first sets where Sealed Safety Data is stored, and the second sets where Transcripts and Safety Cases go. Each takes type `external` with the ID of the same customer-owned Amazon S3 bucket. Anthropic checks both, and one failed check on either field stops the whole request.